Before a budget review, a procurement lead wants to show how much her company's discount saved on Claude last month, and she has been estimating it by hand. Both figures she needs appear on every row of the legacy Claude Enterprise cost report, `GET /v1/organizations/analytics/cost_report`. The `list_amount` field is the list price before discount. The `amount` field is the cost after discount and before credits, so credits are not reflected in it. Subtracting `amount` from `list_amount` gives the discount for that row.

Both fields are strings in fractional cents, so her script must parse them as decimals and divide by 100 to get dollars. The `currency` field is currently always `"USD"`.

Access needs a Claude Enterprise plan and an API key with the `read:analytics` scope. A new integration should call `GET /v1/organizations/analytics/cost` in the Usage and Cost Analytics API.